**We upgraded from Claude Opus 5 to Opus 5.6. Do we get more fallback options?**

*Our config has always named one backup model for refusals. Has that widened?*

Yes, from one model to three. Claude Opus 5 permits only `claude-opus-4-8` as a fallback. Claude Opus 5.5 permits two, `claude-opus-5` and `claude-opus-4-8`. Claude Opus 5.6 permits `claude-opus-5-5`, `claude-opus-5` and `claude-opus-4-8`. Your existing `claude-opus-4-8` entry therefore stays valid after the upgrade, and you can add either of the other two.

The permitted set applies to entries in a `fallbacks` list and to a retry that redeems fallback credit on Claude Platform. Remember that a model your account can't access counts as not permitted, even when it appears in the set.